**One of the reads in the estate-and-tax-brief skill got refused because too many subagents were running. Does Claude just send it again?**

No. The estate-and-tax-brief skill in the Claude for Financial Advisors plugin tells Claude to do that read itself, inline, in the same turn. The same applies when a dispatch errors, returns `CANNOT CALL`, or hasn't come back by the time the turn would otherwise end. The inline read uses the same system, the tools found for it, the same schema and the same window, and its result enters the brief as a returned block would. The skill's rule is that "a slower brief is the fallback, a half-built one never is." Two cases don't count as outstanding: an `IDENTITY MISMATCH`, which becomes a question to the advisor, and a read still waiting on the book-of-record question.